# How to change models in a conversation that uses async tools

A Claude Messages API request uses async tools when it has the wait tool (named `wait`), a running result (`status: "running"`), or a late result that follows an earlier result of the same call. Such a request can name models in three places, and each must support async tools. Check all three when you swap a model.

1. **The request's own model.** An unsupported one returns the 400 error `does not support async tools`. Pick a model that supports async tools. To stay on the unsupported model, turn the async calls into ordinary calls, each with one final result, and take the wait tool out of `tools`.
2. **The `fallbacks` list.** One unsupported entry returns `uses async tools, which that model does not support`. Go entry by entry, deleting each unsupported model or substituting a supported one. When nothing is left in the list, send the request without `fallbacks`.
3. **The advisor tool's `model`.** An unsupported advisor returns `cannot be used as an advisor in a request that uses async tools`. Either name an advisor model that supports async tools or drop the advisor tool from `tools`. Before doing either, look for thinking blocks in `messages`: both edits can fail the prefix check that applies to those blocks. Removal also has separate conditions, covered by the advisor tool's rules for multi-turn conversations.

A different model won't clear `not available for HIPAA-configured organizations`. That 400 error comes from the organization: async tools are unavailable where HIPAA readiness is enabled. Its fix is the second option from step 1, ordinary calls and no wait tool.

That conversion invalidates the prompt cache from the first edited message, and from the start once the wait tool is removed.